**Showing a gateway's models in the Claude Code `/model` picker**

People who point `ANTHROPIC_BASE_URL` at an Anthropic-compatible gateway can have Claude Code's `/model` picker filled from that gateway's `/v1/models` endpoint. Whether this happens by itself depends on the version. It began on May 1, 2026 with 2.1.126 and needed no opt-in up to and including 2.1.128. The May 6, 2026 release, 2.1.129, ended the automatic behavior and required an environment variable to turn the listing on: `CLAUDE_CODE_ENABLE_GATEWAY_MODEL_DISCOVERY=1`.